**I edited `REVIEW.md` on my feature branch, but `/code-review` doesn't seem to use my version. Which copy does it read?**

It follows the copy on your `origin` remote's default branch. For the `REVIEW.md` at the repository root, Claude Code's `/code-review` uses that default branch's version as of your last fetch, so fetch again if the file changed on the remote. This requires Claude Code v2.1.333 or later.

Subdirectory `REVIEW.md` files come from the default branch too, with more conditions. The review follows them only when you pass a commit range or give no target, and it does so for most subdirectories that have committed changes. That behavior needs v2.1.334 or later.